`test-fixtures/corpus/threads/INC-2043.md` is a file in Anthropic's GitHub repository anthropics/oncall-kit, the On-Call Kit. It is a test fixture, and its heading says so: "INC-2043 — 2026-05-11 (FICTIONAL — test fixture)". The incident thread it contains is invented, so the person, date and details in it are not real. In the thread, a bot reports that the alert `artifact-store-errors` is firing. A responder named Priya Shah then gives the root cause as an artifact store cleanup job that deleted fresh cache entries, fixes the retention rule, and resolves the incident 33 minutes in, with metrics back to baseline.